`zoomAccessToken` is the token passed to `startMeeting` in the Zoom Meeting SDK React Native wrapper. The Zoom plugin for Claude, part of Anthropic's knowledge-work-plugins repository, identifies it as a ZAK token and gives its purpose as host start, meaning starting a meeting as the host. The plugin writes the call with the ZAK token and the meeting number:

```
startMeeting(zoomAccessToken=ZAK, meetingNumber)
```